**Inputs and output of the Compliance API data source in the Anthropic Terraform provider**

To learn whether the Compliance API is enabled for an organization, a user of the Anthropic Terraform provider (public beta) has no documented arguments to fill in: the schema of the `anthropic_compliance_settings` data source shows neither a required nor an optional one. The answer comes back through exactly one attribute at the top level, which can be read but not set. That attribute has the type Attributes, and its name is `state`.